**`ExitWorktree` in the TypeScript Agent SDK**

`ExitWorktree` exits the current git worktree and returns to the original working directory. The required `action` decides what remains: `"keep"` leaves the worktree and its branch on disk, and `"remove"` deletes both.

```typescript
type ExitWorktreeInput = {
  action: "keep" | "remove";
  discard_changes?: boolean;
};
```

When the worktree being removed has uncommitted files or unmerged commits, `discard_changes` must be `true`.